A business that already holds accounts with AI model providers, such as a Claude Platform organization, may want to use them with a routing service. The Claude Marketplace listing for Ramp Router describes this option as "Bring your provider accounts." It states that eligible accounts, the Claude Platform organization included, can be connected to Ramp Router through supported connections.